An engineer at a travel booking site is writing a Go tool that shows which add-ons each team's Slack assistant has, with a picker for adding more. She needs a field to read and somewhere to get valid IDs.

In the Claude Tag API, a beta open only to Claude Enterprise organizations, those add-ons are the plugins of a Bundle, which is a set of instructions and access attached to Slack channels or workspaces. The field is `plugin_ids`, spelled differently in four SDKs:

| SDK | Field |
| --- | --- |
| Go | `PluginIDs` |
| Java | `pluginIds` |
| C# | `PluginIds` |
| PHP | `pluginIDs` |

To fill the picker, use the Plugins API, which returns the organization's plugin IDs as a paginated list, so the tool has to follow the pages. Organizations with HIPAA readiness enabled can't use the Plugins API.